Nadia has photographed weddings for twenty years and wants to get better at judging AI answers, but she doesn't know how to practice.

The Expert Discernment exercise in Claude Academy's AI Fluency Framework Foundations course suits her, because it uses a topic you already know well. You start a new conversation with Claude and ask for three different explanations or analyses of one specific aspect of that topic. The course's examples include depth of field in photography and fermentation techniques in cooking.

Nadia asks for three explanations of depth of field. She then evaluates each in three ways: Product Discernment for the quality of the output, Process Discernment for how Claude approached the task, and Performance Discernment for how Claude behaved in the interaction.